A request for all versions of one skill, `GET /v1/skills/{skill_id}/versions`, returns a list, yet on Claude Models on Google Cloud (Anthropic managed) the IAM permission it needs is `skills.get`. That permission also authorizes `GET /v1/skills/{skill_id}`, `GET /v1/skills/{skill_id}/versions/{version}`, and the version's `/content`. Viewer, User, and Admin hold it along with `skills.list`. The remaining three skill permissions, `skills.create`, `skills.update`, and `skills.delete`, are limited to User and Admin.